The administrator of a fintech's sanctions-screening service learns that an onboarding agent will connect to it. He asks which part of the agent gets the connection, whether it can change anything in his service, and whether it also handles files sent by applicants.

In the KYC Screener managed-agent template in Anthropic's `anthropics/financial-services` repository, the connection belongs to the `rules-engine` / Orchestrator tier. Its screening connector is read-only, and it is the only connector among the template's three tiers: `doc-reader` and `escalator` have none.

This tier does not touch the onboarding documents, which the template treats as untrusted; that job falls to `doc-reader`. The `rules-engine` / Orchestrator tier has four tools: `Read`, `Grep`, `Glob` and `Agent`. `Write` and `Edit` are not among them, since those go to `escalator`. The administrator can therefore expect read-only access from a tier that has no contact with applicants' files.